Vulnerability Triage in the Claude Security plugin ends with an offer to turn the report's valid findings into patches. Accept that offer in Claude Code to get them. The timing matters: if you commit, pull, or switch branches before accepting, you have to start a new triage. Once the patch job ends, run `git status`, since an agent can edit your own files by mistake.